A shell profile on the server of a pottery-supply store exports the owner's API credentials at every login, which is convenient for quick experiments. The same login is about to be used to update the store's glaze-advice agent.

That combination needs one command first. With self-hosted Claude Managed Agents on Docker Compose, three variables travel from the terminal into the server: `ANTHROPIC_BASE_URL`, `ANTHROPIC_API_KEY` and `ANTHROPIC_AUTH_TOKEN`. Compose passes along whatever values they hold, and the server uses those values for its model calls. To keep the owner's experimental settings out of the upgraded stack, clear them in the terminal where Compose commands will run:

```bash
unset ANTHROPIC_BASE_URL ANTHROPIC_API_KEY ANTHROPIC_AUTH_TOKEN
```

This belongs to the terminal setup, ahead of preparing the new release's files.